R&D spending and capital efficiency get extra weight when S&P Global's tear-sheet skill (anthropics/financial-services) lays out an acquisition target's numbers for a corporate development team. Beside Revenue, Revenue Growth %, Gross Margin %, EBITDA and EBITDA Margin %, the table carries R&D Expense, R&D as % of Revenue, Capex, Free Cash Flow and FCF Conversion (FCF/EBITDA). That added emphasis is what separates it from the otherwise similar IB/M&A version. The table is the three-year Financial Summary of the Corporate Development tear sheet.